An education-software company is building an internal form where curriculum teams pick add-ons for Claude in their Slack channels. The prototype assumes any ID typed into the form will be accepted, and the developer is surprised when one request is refused.

The form manages plugins on a Claude Tag Bundle, which gives Claude tools in the Slack channels and workspaces it's attached to. It does so through the Claude Tag API, a beta limited to Claude Enterprise organizations. Bundles have rules and limits that govern which plugins can be added, along with entry rules and limits for the plugin list. The API refuses a plugin that doesn't meet the conditions for adding plugins.

The developer should look up the Claude Tag Bundle rules and limits and have the form handle refusals. One case to expect: the API can't add some removed plugins back, such as one limited to a group of members.